`endSession()`, `pause()` and `resume()` are the session control methods of a `ZoomCobrowse` instance, according to the Cobrowse SDK features reference in the partner-built Zoom plugin for Claude. With the instance stored in a variable named `cobrowse`, the first call ends the Zoom Cobrowse SDK session, the second pauses it and the third resumes it. The reference shows each one called without arguments.

```javascript
cobrowse.endSession();
```

```javascript
cobrowse.pause();
cobrowse.resume();
```